# Troubleshooting: a Claude Code extension is doing the wrong job

**Symptom: you paste the same deployment checklist into Claude Code again and again.**
Repeatable procedures belong in a skill. Skills are markdown files that equip Claude with domain expertise and reusable workflows, and you can trigger one with `/<name>`, for example `/deploy`. For a skill with side effects, set `disable-model-invocation: true`. Nothing from it loads until you invoke it, and it runs only when you name it.

**Symptom: Claude loads an unrelated skill, or ignores the one you expected.**
Claude matches your task against skill descriptions, so vague or overlapping descriptions cause wrong picks and misses. Make the descriptions distinct, or invoke the skill directly with `/<name>`.

**Symptom: a skill describes an external service, but Claude needs a connection to it.**
A skill holds knowledge and instructions. MCP is the extension that connects Claude to external services. If a server is already set up, run `/mcp` to see each server's connection status. Claude Code reconnects to remote servers automatically if they drop.

**Symptom: you suspect MCP tools are using up context.**
Tool search is on by default, so idle MCP tools consume minimal context. Run `/context all` to see how many tokens each loaded MCP tool uses, and disconnect servers you are not actively using.

**Symptom: you keep asking for linting or logging by hand.**
Automate the action with a hook. Claude Code runs hooks at lifecycle events such as tool execution, session boundaries, prompt submission, permission requests and compaction. A hook adds nothing to context unless it returns output that gets added as messages to your conversation.